When a device setting up a Claude Desktop SSH remote session receives a web page instead of the file it requested, perhaps a proxy's block page or the network's sign-in page, the message is `Sign in to your network or ask your IT team to allow <address>` and the code is `[DOWNLOAD_GOT_WEB_PAGE]`. An outright refusal is reported differently. HTTP `403`, HTTP `407`, and certificate errors are examples of a firewall, a proxy, or the download server refusing the request, which appears as `[DOWNLOAD_BLOCKED]`.